`inferenceBedrockBaseUrl`, the Claude Desktop on 3P (third-party inference) key for an Amazon Bedrock VPC endpoint or gateway proxy address, is origin-pinned. This means that a URL delivered by a bootstrap server must share the origin of `bootstrapUrl`, or Claude Desktop drops it. Setting `bootstrapOidc` lifts the limit. The limit also does not apply to a value set in an MDM profile, in the local configuration file or in the Enterprise Admin Console.